**Q: Isn't `managedMcpServers` only for third-party deployments? We're on a standard Claude Desktop deployment and want the Microsoft 365 connector.**

It works on standard deployments as well. Claude Desktop v1.25927.0 (2026-08-04) changed `managedMcpServers` and `microsoftAuthBroker` to be supported on standard deployments in addition to third-party (3P) ones. As a result, an administrator can enable the built-in Microsoft 365 connector by adding it to `managedMcpServers` through MDM (device management). Updating the app does not switch it on: the built-in connector stays off unless it is configured, so users get it only after an administrator adds that entry.